**Q: I'm new to Linux. Installing Claude Code with npm gives me permission errors. What should I do?**

Create a user-writable npm prefix, meaning a directory in your home folder that npm uses for global packages. This is the fix that the troubleshooting guide in anthropics/claude-code-monitoring-guide gives when `npm install -g` fails with permission errors on Linux. You save a list of your existing global packages, create `~/.npm-global`, point npm at it, add its `bin` folder to PATH, and install Claude Code:

```bash
npm list -g --depth=0 > ~/npm-global-packages.txt

mkdir -p ~/.npm-global
npm config set prefix ~/.npm-global

echo 'export PATH=~/.npm-global/bin:$PATH' >> ~/.bashrc
source ~/.bashrc

npm install -g @anthropic-ai/claude-code
```

If your shell is zsh, use `~/.zshrc` in place of `~/.bashrc`.